**From HH:MM:SS to a tool input: a Claude example**

A user who asks for the exact time "formatted as HH:MM:SS" states the format in everyday notation, while a function needs it as a parameter. The tool use example in Claude Academy's course on Claude with Google Cloud's Vertex AI shows the translation. There, Claude's reply carries the value `"%H:%M:%S"` for an input called `date_format`. That input appears inside a ToolUse block (Claude's instruction to the developer's code about which tool to run), and the function that the block calls is `get_current_datetime`.